**Letter to a colleague on the phrase "Hosted on Azure" in Claude in Microsoft Foundry**

Dear Tomás,

You asked what we are picking when the deployment setup for Claude in Microsoft Foundry offers two hosting options. The choice is made while configuring the deployment, so it helps to understand it beforehand.

Both options are services that Anthropic operates. The names describe whose infrastructure runs inference. With Hosted on Azure, Anthropic processes prompts and completions on Azure and keeps retained content there, which covers anything its safety systems flag for Anthropic to review. Operational data with no prompts or completions in it goes to Anthropic's own systems outside Azure; safety classifier scores, identifiers, and usage and billing data are examples.

The catalogs also differ. Azure hosting has some Opus, Sonnet, and Haiku models. Anthropic hosting has all the Claude models that Microsoft Foundry makes available. Most workloads are advised to use Azure hosting. The reason to go the other way is needing a model hosted only on Anthropic or a feature available only there, and the price of that move is that Global Standard becomes the sole deployment type.

On the legal side, customers who use Claude through Foundry fall under Anthropic's data use terms at https://www.anthropic.com/legal. Anthropic is an independent processor for Microsoft and provides its safety and data commitments. For any customer with HIPAA or data retention requirements, the review of data handling on Claude in Microsoft Foundry comes before the first request, not after.

Regards,
Ines